**Q: I've declared my site in `frameDomains` for my MCP App in Claude. That covers the images and API calls my app's own UI makes too, right?**

Those are declared separately. `frameDomains` is where you list the origin of an embedded site, a website that your app loads in an `<iframe>` inside its view. The view is the rendered instance of your app's UI in Claude, and the requests and assets that it loads itself are declared in the other `_meta.ui.csp` fields. Claude's design guidelines for MCP Apps cover those fields.

Keep `frameDomains` to the sites that you frame. For a custom connector, one added by URL, that list should stay short and stable, since Claude can ask the user again when you declare an origin they haven't seen listed.